**`CLAUDE_CODE_DISABLE_FILE_MENTIONS` in Claude Code**

`CLAUDE_CODE_DISABLE_FILE_MENTIONS=1` turns off Claude Code's insertion of files referenced with `@` in a prompt. Claude then gets the mentioned paths, along with a note to read them using its file tools. If it does read them, your matching PreToolUse hooks run. Set the variable in your shell, user settings, or managed settings; Claude Code ignores it in project and local settings. It requires Claude Code v2.1.299 or later.

```bash
export CLAUDE_CODE_DISABLE_FILE_MENTIONS=1
```